Every time Claude logs in to a booking site for an events coordinator, the site emails him a six-digit number, and he switches windows to copy it over.

Claude Desktop on third-party (3P) deployments can shorten this. With the boolean `builtinBrowserSignInCodesEnabled` turned on (since version 20.10192.0, not available in the Admin Console), Claude can find a one-time sign-in code in his connected apps, such as email, and offer it for him to approve. It applies in the built-in browser and in Claude in Chrome. He can always type a code himself.

Claude offers no code at sites the app knows as banks or payment sites, nor at the sign-in services of Google, Apple, Microsoft, Okta, Auth0 and GitHub. A code that Claude finds stays in the chat and in any logs that hold the chat.